**Comparison: Courses, Documents and Forms in the Oneteam Connector for Claude**

Oneteam's connector for Claude reaches several kinds of content in the Oneteam Employee Experience Platform. Three of them are academy courses, documents, and forms and surveys, and the listed capabilities differ for each.

| Content | Capabilities compared here | Tools include |
|---|---|---|
| Academy courses | Create courses with content and quiz modules, update modules and screens, translate a course into other languages | `create_academy_course`, `update_course_module`, `translate_course` |
| Documents | Browse every document folder, create knowledge-base pages | `list_document_folders`, `create_document_page` |
| Forms and surveys | List forms and surveys, read submissions | `list_forms`, `list_surveys`, `get_form_submissions` |

For authoring, academy courses have the widest set of actions among the three. Claude can build a course, revise its modules and screens afterwards, and produce versions in other languages.

Documents combine browsing with creation. The folders are presented as a flat, path-labelled list, meaning a single list in which each folder carries its path. A new knowledge-base page can be created from either Markdown or HTML.

The capabilities that Oneteam lists for forms and surveys concern finding and reading. Claude lists what exists and reads the submissions, and the answers are resolved to human-readable values.

In practice, a user who wants material with a quiz would ask Claude for an academy course, since quiz modules are part of courses. Text already written in Markdown or HTML fits a knowledge-base page. A user who wants to know what colleagues answered on a form would turn to its submissions.